**Q: Agent looks hung in riv2025-long-horizon-coding-agent-demo. How do I kill it?**

For a stuck agent or stale session in Anthropic's archived riv2025-long-horizon-coding-agent-demo, first check the AWS SSM parameter `/claude-code/session-id`, which shows the current session. Stop that session by passing its ID in place of `xxx`:

```bash
make stop-session SESSION_ID=xxx
```

The alternative is `make reset`, which clears everything. It goes much further, since it also deletes the `agent-runtime` branch, closes open `agent-building` issues and empties the S3 screenshots and previews buckets. Keep in mind the repository's note that the agent takes 20-30 minutes before its first commit. The project was built for AWS re:Invent 2025 and is no longer maintained.